Code written today for Claude account login may need updates, since the endpoints, parameters and behavior it relies on can change during the beta. The feature also might not suit production use. The Service Specific Terms apply to it, along with the developer's agreement with Anthropic, for example the Commercial Terms of Service. These conditions hold because signing in with Claude is a Beta Service, meaning prerelease software.